**Isometric in the Claude marketplace: an overview**

Isometric is a plugin listed in the Claude marketplace at claude.com/marketplace/plugins/isometric. The listing carries the tagline "Agentic certification for the industrial economy" and offers an "Add to Claude" link, which opens in a new tab and is how the plugin is added.

Isometric describes itself as the agentic certification platform for the industrial economy. "Agentic" refers to the use of AI agents, and the listing explains how those agents fit in. According to Isometric, they work alongside human verifiers and review every data point. The stated purpose is to free expert judgment "for the calls that matter." The model Isometric presents therefore keeps people in the process: the agents take on the exhaustive review, and the human experts concentrate on the decisions that need them.

The listing also sets out the platform's scope. Isometric says it brings these areas onto a single platform:

- carbon removal
- superpollutant reduction
- low-carbon energy
- low-carbon fuels
- low-carbon materials

These descriptions of method and coverage are Isometric's own claims as published on its marketplace page. Alongside them, the page names the 13 tools that the plugin provides.